The CoCounsel Legal plugin for Claude is not meant for analytics, calculations or outcome predictions. Its README gives an example of each. An analytics request is "How often has Justice Scalia ruled in favor of...?" A calculation is "What is the last possible filing date if...?" An outcome prediction is "How likely is plaintiff to prevail on summary judgment?" Information about specific judges, attorneys or parties is excluded as well.